Keeping developers' claude.ai logins to Claude Code within one organization takes two keys working together in the managed settings that the organization deploys. One carries the UUID of the permitted organization, and that is `forceLoginOrgUUID`. The other limits the kind of account used to log in, and that is `forceLoginMethod`, whose value for claude.ai sign-in is `"claudeai"`.

```json
{
  "forceLoginOrgUUID": "xxxxxxxx-xxxx-xxxx-xxxx-xxxxxxxxxxxx",
  "forceLoginMethod": "claudeai"
}
```